**We let individual people look after Claude's setup in their own Slack channels. How do I audit who was given that job and who lost it?**

Two Compliance API activity types cover this. `ccr_channel_manager_added` is logged when an org owner or admin assigns an organization member to manage one Slack channel's Claude-in-Slack configuration, and `ccr_channel_manager_removed` is logged when an owner or admin takes that assignment away. Request both together:

```
GET /v1/compliance/activities?activity_types[]=ccr_channel_manager_added&activity_types[]=ccr_channel_manager_removed
```

The two types share their identifying fields. `user_id` is the tagged ID of the member, `slack_channel_id` (like "C01ABC...") is the channel, and `slack_team_id` is included alongside it. `agent_id` is the channel's Claude agent, with a cagt_... ID, against which the assignment is recorded.